**Reference: The 24 Tools of the Typefully Integration for Claude**

The marketplace listing for Typefully, a social media scheduler that connects to Claude, names 24 tools. A tool here is a named operation that the integration makes available to Claude. The listing gives them as one alphabetical list; below they are sorted into groups by the words in their names.

**Drafts (5):** `create_draft`, `edit_draft`, `get_draft`, `list_drafts`, `delete_draft`

**Queue (2):** `get_queue`, `get_queue_schedule`

**Media (2):** `create_media_upload`, `get_media_status`

**Tags (1):** `create_tag`

**Comments and threads (6):** `create_comment`, `list_comments`, `delete_comment`, `comments_add_comment_to_thread`, `comments_resolve_thread`, `delete_thread`

**Engagements (4):** `create_engagement`, `list_engagements`, `get_engagement_parent`, `engagements_detach_engagement`

**Remaining tools (4):** `get_me`, `list_social_sets`, `get_social_set_details`, `linkedin_resolve_linkedin_organization_from_url`

Comments and threads form the largest group, with six tools, followed by drafts with five. Both queue tools begin with `get_`, and `create_tag` is the only tool whose name refers to tags.

Most names start with a verb: `create_`, `get_`, `list_`, `edit_`, or `delete_`. Four names start with a subject prefix instead. Two of them use `comments_` (`comments_add_comment_to_thread` and `comments_resolve_thread`), one uses `engagements_` (`engagements_detach_engagement`), and one uses `linkedin_` (`linkedin_resolve_linkedin_organization_from_url`). Three tools begin with `delete_`: `delete_draft`, `delete_comment`, and `delete_thread`. Among all 24 names, LinkedIn is the only social platform that appears.